A game studio runs its Claude Enterprise MCP tunnel on Helm to reach a build dashboard. Someone pasted the wrong credential into the cluster, and setup failed. An Owner has since created a new setup token.

On Helm, that token lives in the Secret `tunnel-setup`, under the key `setup-token`. If the old Secret holds a wrong credential, write down which one first, since it stays valid. Then replace the Secret and paste the token when prompted:

```bash
kubectl -n mcp-tunnel delete secret tunnel-setup --ignore-not-found
(
  printf 'Setup token: '; read -rs TOKEN; echo
  [ -n "$TOKEN" ] && printf %s "$TOKEN" |
    kubectl -n mcp-tunnel create secret generic tunnel-setup \
      --from-file=setup-token=/dev/stdin
)
```

Success prints `secret/tunnel-setup created`. Use a different install name in place of `mcp-tunnel` if yours has one. Research preview tunnels need release 3.0.0 or later.